**Checking that the transfer worked**

Fatima, a nonprofit grant writer, has just pasted her old assistant's notes into Claude on the web and submitted them. She wants quick proof that Claude picked up her funders and deadlines, and she was about to quiz it item by item.

Claude's memory import flow, in the new memory experience, has a built-in check. Once the import is complete, the updated memory appears shortly after. Fatima can then click "See what Claude learned about you," which starts a new conversation using this prompt:

```
I updated my memory. What did you learn about me?
```

She can compare the reply with her exported text. Gaps are possible: memory imports are experimental, so Claude may not always successfully incorporate imported memories, and it may not retain personal details unrelated to work.